**Troubleshooting: "We need higher Claude API rate limits and can't find a way to upgrade our tier"**

**Symptom.** A team building on the Claude API expects its traffic to grow and goes looking for an upgrade. Someone suggests adding funds to the account to reach the next usage tier.

**Why that suggestion fails.** The Claude API has no deposit or purchase that raises a customer's usage tier. Tiers are assigned automatically, so paying more will not produce the result that the team wants.

**What to check first.** Open the Claude Console and read the account's tier and its current rate limits. Then compare those limits with what the application actually uses.

**What to do next.** The answer depends on that comparison.

- If usage has reached 50% of the current limits or more, submit a request for higher limits in the Claude Console.
- If usage is still under half of the current limits, the account does not yet meet the condition for a Console request. An application that uses 30% of its limits, for example, has to reach at least 50% before the team can ask there.

**When the need is different.** Some teams want limits that are custom to them, or they want committed capacity. Those arrangements go through Anthropic's sales team, which is the contact for both.